# `/change-request` standalone and with connectors

The change-request skill belongs to the Operations plugin in Anthropic's `anthropics/knowledge-work-plugins` repository. It serves people who are proposing a system or process change that needs approval, readying a record for change advisory board (CAB) review, documenting risk and rollback steps before a deployment, or planning stakeholder communications for a rollout. It works standalone from the details a user supplies, and it does more when tools are connected.

**Standalone.** The skill yields a markdown document headed by title, requester, date, priority (Critical, High, Medium or Low) and status (Draft, Pending Approval, Approved, In Progress or Complete). Sections for Description, Business Justification, Impact Analysis, Risk Assessment, Implementation Plan, Communication Plan, Rollback Plan and Approvals Required come after the header.

**Connected.** Each kind of tool adds actions that relate to a part of that document.

| Related table | Its columns | Connected tool | What the skill adds |
|---|---|---|---|
| Approvals Required | Approver, Role, Status | ITSM (IT service management) tool | It creates the change request ticket automatically and pulls the change advisory board schedule and approval workflows. |
| Implementation Plan | Step, Owner, Timeline, Dependencies | Project tracker | It links related implementation tasks and dependencies and tracks progress against milestones. |
| Communication Plan | Audience, Message, Channel, Timing | Chat tool | It drafts stakeholder notifications and posts change updates to the relevant team channels. |

Each set of added actions applies only if that kind of tool is connected.